**Questions and answers on the law-student plugin's exam-forecast skill**

*When is the skill supposed to come into play?*
Exam-forecast, part of the law-student plugin in Anthropic's claude-for-legal GitHub repository, is intended for a student who shares past exams or says something like "predict the exam", "analyze past exams" or "what's on the exam".

*Does it actually predict the exam?*
It does not, even when the student uses that word. The skill describes itself as "Not magic. A forecast, not a prediction." It has no way to say what the upcoming exam contains. What it can report is what appeared on earlier exams and what seems likely to return, judged against the topics the syllabus covers.

*Why would old exams help at all?*
The skill rests on the view that each professor leaves fingerprints on an exam. The same structures of hypothetical fact pattern turn up again, the same traps reappear, and the proportions among subjects repeat. In its words, "Students who have prior exams study smarter; students who don't, study harder."

*What happens with a professor who has no past exams?*
A new professor leaves nothing to analyze, so no forecast is possible. Claude is instructed to tell the student this and to provide only a syllabus-based account of which subjects were covered.

*Where does the forecast go?*
It is saved under the plugin's config directory, in a folder named for the class and a file named for the date:

```
~/.claude/plugins/config/claude-for-legal/law-student/exam-forecasts/[class]/forecast-[YYYY-MM-DD].md
```

*How should the saved file be used?*
The skill frames it as a weighting heuristic, meaning a rough guide for distributing review time among topics, and not as a statement of what the professor will ask.